**The AWS CLI on my machine is years old. Good enough for Claude on Amazon Bedrock?**

Only if it's version `2.13.23` or newer; otherwise install a newer one. That's the first of three steps, all of which assume you already have an AWS account with programmatic access configured:

1. Install AWS CLI `2.13.23` or later.
2. Configure your credentials. You can use the AWS configure command, or find them by opening **Command line or programmatic access** in your AWS dashboard and following the directions in the modal window.
3. Confirm that the credentials work:

```bash
aws sts get-caller-identity
```

After that, install an SDK for Bedrock, either one of Anthropic's client SDKs or an AWS SDK such as Boto3.